# Troubleshooting: a bucket stays in `pending`

**Context.** In the Claude API's Google-managed data controls (beta), the `storage` control holds the end customer's Cloud Storage bucket for each region of Claude on Google Cloud's Agent Platform. When the control is enabled, `storage.status` reports on each region.

**What the status means.** A `pending` region is verifying the bucket that was configured for it. This differs from `not_configured`, where no bucket has been set.

**Where to look.** Read `failed_checks` on the `pending` status. It lists the checks that the latest reported verification attempt failed, and it is an empty array when none has failed. Each entry names the failing check in `check`, which takes one of these values:

- `label_mismatch`
- `location_mismatch`
- `encryption`
- `versioning`
- `bucket_settings`
- `lifecycle_rules`
- `deletion_policy`
- `grant_mismatch`
- `kms_key_refused`
- `probe_failed`
- `project_not_verified`

Anthropic may add values to this list. The entry's `message` says what failed and, where the end customer can fix it, what to change.

**The required label value.** Each bucket set up for a profile must have the label value given in `bucket_label_value`, a top-level string on the profile's `BetaGoogleManagedDataControls` object. That value never changes, so compare the bucket against it.

**Which bucket is in use meanwhile.** The `effective_bucket` field identifies the bucket that the region applies now, by `bucket_name` and by `project_number`, a string holding the Google Cloud project's number in decimal. While a replacement bucket is `pending` or `failed`, this field points to the previous bucket. It is `null` when the region applies no bucket.